A developer maintains a product-description generator for an online furniture shop, built on the Claude API. He has 40 test products. He reads every failure, adjusts the prompt until each one passes, and reaches a near-perfect score on those 40. Then the spring catalogue arrives and the descriptions look no better than before.

This is a key pitfall named in the `/claude-api hillclimb` workflow: fooling yourself by tuning on the same cases you score on. Hill-climbing means improving an app in rounds against a fixed eval, a set of scored cases. When the cases that shape each change are also the ones that produce the final number, the score can flatter the app.

The remedy is to keep the two roles apart. He reads failures from one group of products while iterating, and he judges the outcome by the change on a test set, compared with where he started.